Running an earlier model such as `claude-sonnet-4-6`, `claude-opus-4-5-20251101` or `claude-haiku-4-5-20251001` does not rule out serving users in other languages. Those models are supported alongside `claude-haiku-5-5`, `claude-sonnet-5-6`, `claude-opus-5-6`, `claude-mythos-5-2` and `claude-fable-5-2`. The capability also has stable status wherever it is offered: Microsoft Foundry, both the Google-managed and Anthropic-managed Claude Models on Google Cloud, Claude Platform on AWS, Amazon Bedrock, Amazon Bedrock (bedrock-runtime) and the Claude API. Claude Platform names it multilingual support.